Working from her laptop, a backend developer named Aiko wonders whether she can start preparing Claude for on-call duty before anyone has added it to Slack. With the `oncall-setup` skill in Anthropic's oncall-kit, she can. Phases 0–3 run either in the Slack channel or in a local Claude Code session in the repo. Phase 4, Install, requires the channel. For that phase, `@Claude` must be invited to the on-call channel and to each alert channel to watch, and a Claude org Owner must add the repo to the channel's access bundle. The skill has Claude tell a local user this during Phase 0 so it is no surprise later. Aiko's next stop is the kit's `TAG-SETUP.md`, which separates what she can do herself from what needs the Owner and contains a paste-ready request message.